Ploy, an AI marketing platform with a plugin in the Claude marketplace, is used inside Claude for three broad jobs, according to its listing. The first is building and improving a website, the second is growing that site's traffic, and the third is turning more visitors into customers. One prerequisite applies before any of this work: the user has to connect a Ploy account to get started.